**Design note: why the stream opens first in a Ruby Managed Agents client**

A Claude Managed Agents session reports its activity as server-sent events (SSE). In the Ruby SDK, where the feature lives under `client.beta`, one property determines the order of calls: the stream delivers only events that occur after it opens. Two parts of a client depend on that property.

*Starting work.* The client calls `stream_events` before it sends the `user.message`, so the agent's response happens while the stream is already open.

```ruby
stream = client.beta.sessions.events.stream_events(session.id)

client.beta.sessions.events.send_(
  session.id,
  events: [{
    type: "user.message",
    content: [{type: "text", text: "Review the auth module"}]
  }]
)

stream.each do |event|
  case event.type
  in :"agent.message"
    event.content.each { |block| print block.text }
  else
    # status, error and tool branches go here
  end
end
```

The agent's words arrive in `:"agent.message"` events as a list of content blocks, each with a `text` value.

*Coming back after a disconnect.* A fresh stream cannot supply what happened during the gap, so the history comes from `client.beta.sessions.events.list(session.id)`. The stream is still opened first and buffers while the list is read. An event can therefore show up in both places, which a `Set` of IDs resolves. Fill it with `auto_paging_each { |past| seen_event_ids << past.id }`, skip repeats in the live loop with `next if seen_event_ids.include?(event.id)`, and add each new ID as it arrives.

Skipping an event as a duplicate does not settle it. A tool call marked `ask` is paused until the client decides, and one found in the history with neither a confirmation nor a result still needs a `user.tool_confirmation`. Calls that pause after the reconnect need the same answer.